# Troubleshooting: "when thinking is disabled on this model" errors from the Claude API

**Applies to:** Claude models that limit effort (`output_config.effort`) while thinking is turned off with `"disabled"` or `"between_tools"`. Only some models impose this limit.

**Symptom 1: the effort level is too high.** A request that turns thinking off and sets effort to `xhigh` or `max` gets a 400 `invalid_request_error`:

```text
output_config.effort 'xhigh' is not supported when thinking is disabled on this model. Use effort 'high' or below, or enable thinking.
```

**Symptom 2: the effort level moved.** A conversation with thinking off switches to another level partway through. The 400 error points at the position of the message that introduced the new level:

```text
messages.N: output_config.effort 'low' differs from the 'high' in effect before it; effort cannot change when thinking is disabled on this model. Use effort 'high', or enable thinking.
```

**Check how thinking was turned off.** Claude Sonnet 5.5 refuses `{"type": "disabled"}` and uses `between_tools` as its off switch, at `high` effort or below. In that mode Claude Sonnet 5.5 does not think before responding, although the short updates it writes between tool calls are returned as thinking blocks. These request fields are a valid pairing:

```json
{
  "thinking": {"type": "between_tools"},
  "output_config": {"effort": "high"}
}
```

**Resolution.** Both symptoms share two remedies:

| Priority | Change |
|---|---|
| Thinking must stay off | Pick one level, `high` or below, and hold it for the whole conversation. |
| Effort must go higher or vary between turns | Remove the `thinking` field (`Thinking` in C# and Go), or send `{"type": "adaptive"}`. |

**Common misstep.** The words "enable thinking" in both messages suggest `{"type": "enabled"}`. These models reject that value.